Every connection held by the experimental `mcpdo` client for Model Context Protocol (MCP) servers has a name. Connecting the catalog entry `my-server` yields a connection called `my-server`. An ad-hoc target borrows its first token, so `mcpdo connect node build/index.js` is called `node`, a `docker` command is called `docker`, and a URL target carries the URL as its name. To pick another name for an ad-hoc connection, supply `@name` at connect time:

```bash
mcpdo connect @api https://example.com/mcp
```